**Q: There's a slipping deadline I might still rescue. My instinct is to put it in this week's report anyway. Is that in line with the Operations plugin's status-report guidance?**

Yes. The status-report skill in Anthropic's Operations plugin advises being honest about risks, and it explains why in two short sentences: "Surfacing issues early builds trust. Surprises erode it." Reporting the deadline now, while it is still a risk, is the early surfacing the skill recommends. Holding it back until it fails would produce the kind of surprise the skill warns about. The `/status-report` template gives you a place for it in the Risks and Issues table, where you can state the impact, describe the mitigation and name an owner.